**Q: I've negotiated plenty of NDAs and tend to accept a residuals clause only if it's tightly drawn. Am I right that the triage-nda skill takes roughly the same line instead of banning them outright?**

Yes. The `triage-nda` skill in Anthropic's legal plugin (knowledge-work-plugins repository) wants an NDA to have either no residuals clause or a narrowly scoped one. It spells out what narrow means. If a residuals clause is present, it should be limited to information retained in the unaided memory of individuals, and it should not apply to trade secrets or patented information. The skill lists this check among the problematic provisions that Claude is told to flag during the quick screen of an incoming NDA.